The owner of a bakery in Tartu has hired her first three employees. She has agreed on each person's salary before deductions, and now needs to get from that figure to what each one takes home, along with the declaration that goes with paying wages in Estonia. Her books are in the Arfiti ERP.

For this she can look at Arfiti Estonia, the Estonia country pack for the Arfiti ERP, which is listed as a plugin in the Claude plugin marketplace. The listing states that it covers "gross-to-net payroll with the TSD declaration". Gross-to-net means working from the amount before deductions down to the amount paid out, which is the calculation she needs. The TSD declaration is the Estonian filing that the listing pairs with payroll, so the plugin covers both parts.